**Token counting: three rules for resumable turns**

Token counting on the Claude API works alongside Resumable Messages, the beta (header `resumption-2026-10-08`) that lets a paused turn continue from a resumption token. First, the endpoint accepts the `resumption` parameter. Second, the number it returns includes the incomplete block, meaning the content block that was still unfinished when the turn paused. Third, the resumption token remains usable afterward, so the same token can go into the real resuming request. The SDK's automatic resuming doesn't apply to token counting.